Anthropic's financial services guide to building autonomous AI agents includes "Measure real impact" among its recommendations for Phase 3, the stage of scaling across the enterprise. The guide names three things for institutions to track: operational errors, response times and compliance scores. It also tells them to show concrete return on investment (ROI) in order to secure continued investment in their agents.